During code review for a fitness coaching app, a teammate flags what looks like an API bug. A streamed workout-logging call opens with its arguments as an object, yet every later update is a piece of text, and nobody can see how to merge text into an object.

No merge is needed, because the mismatch is by design. In streamed tool use on the Claude Messages API, the `input: {}` in the `content_block_start` event has a single job: it marks the `tool_use` block's slot in the content array. The real value is built from the `partial_json` strings carried by `input_json_delta` events.

So the client keeps a separate string, appends each fragment to it, and parses it into an object on `content_block_stop`. Under fine-grained tool streaming (`eager_input_streaming: true`), fragments are unvalidated, so that parse can fail and needs a guard.